**Apart from code changes, are there any strings attached to how data is handled with Claude Fable 5.2?**

There were two at launch on November 9, 2026, and both applied equally to Claude Fable 5.2 and Claude Mythos 5.2.

The first concerned thinking blocks. A block that either model produced worked only in the account that produced it or in an account linked to that one, so it could not be reused from an unrelated account.

The second concerned retention. Both models required 30-day data retention, and neither was available under zero data retention. The one exception was express authorization from Anthropic. An organization on zero data retention therefore needed that authorization before it could use either model under those terms.